**Decision guide: does Anthropic's NBIM webinar cover what you need?**

Anthropic's on-demand webinar "Transforming the world's largest sovereign wealth fund with Agentic AI: NBIM's journey with Anthropic and AWS" centers on Norges Bank Investment Management (NBIM). The questions below match common reasons for watching to what Anthropic says the session contains.

*Do you want to hear from an organization that has deployed AI?* The webinar includes a real-world customer story featuring NBIM, which shares its firsthand experience of putting AI into use and measuring its impact. Anthropic's webinar page says NBIM manages the largest sovereign wealth fund in the world, worth roughly $1.8 trillion.

*Are you looking at the financial services industry (FSI) as a whole?* Anthropic and AWS present what they are seeing in FSI and the urgency around AI there, including the business impact related to financial services use cases. Market trends shaping the future of AI in financial services are also part of the program.

*Is your interest in implementation?* Practical implementation frameworks and resources are among the stated learning points, and Anthropic and AWS contribute technical insights.

*Would you like to see the technology running?* The session includes live demonstrations of the technologies driving NBIM's transformation.

A viewer with any one of these four interests will find a matching part in the webinar's stated contents.